**A one-line status check may not repay a container and a script**

A conversation that opens with a single tool call returning a short status has few result tokens and few round trips to save. Starting a container and generating a script can then cost more than they recover, and the first turn is where this is most likely. That small fixed price is the trade behind programmatic tool calling (Claude API, `code_execution_20260120` or later), which accepts it in exchange for large savings on tool-result tokens and model round trips.